**Multiple files in one chat with code execution and file creation**

Code execution and file creation, the Claude app capability that writes and runs code in a sandboxed computing environment, can handle multiple files in a single chat. This lets you produce comprehensive multi-file reports and analyses without splitting the work across conversations. For instance, you can upload a CSV file and ask Claude to create a financial model, write a memo that summarizes it, and generate a PowerPoint presentation to share the results.